# Worked example: a temperature tool in the TypeScript Claude Agent SDK

**Problem.** Write a custom tool (a function that Claude can call) that looks up a temperature, reports it as text and as JSON, and tells Claude clearly when the lookup fails.

**Solution.** Import `tool` and `createSdkMcpServer` from `"@anthropic-ai/claude-agent-sdk"` and `z` from `"zod"`.

```typescript
import { tool, createSdkMcpServer } from "@anthropic-ai/claude-agent-sdk";
import { z } from "zod";

const getTemperature = tool(
  "get_temperature",
  "Get the current temperature at a location",
  {
    latitude: z.number().describe("Latitude coordinate"),
    longitude: z.number().describe("Longitude coordinate")
  },
  async (args) => {
    try {
      const response = await fetch(
        `https://api.open-meteo.com/v1/forecast?latitude=${args.latitude}&longitude=${args.longitude}&current=temperature_2m&temperature_unit=fahrenheit`
      );
      const data: any = await response.json();
      return {
        content: [{ type: "text", text: `Temperature: ${data.current.temperature_2m}°F` }],
        structuredContent: { temperature: data.current.temperature_2m }
      };
    } catch {
      return {
        content: [{ type: "text", text: "The weather lookup failed for these coordinates." }],
        isError: true
      };
    }
  }
);

const weatherServer = createSdkMcpServer({
  name: "weather",
  version: "1.0.0",
  tools: [getTemperature]
});
```

**The schema.** TypeScript tools declare their inputs with Zod, and `args` inherits its types from that declaration, so `args.latitude` is a `number` without any extra annotation. Each `.describe()` call attaches a field description that Claude sees.

**The success path.** The required `content` array carries a readable sentence. Next to it, the optional `structuredContent` field carries the same result as a JSON object, which makes it machine-readable. It accompanies `content` and does not replace it.

**The failure path.** Setting `isError: true` marks the call as failed so that Claude can react. Because the handler catches the exception and writes its own text, Claude reads the message you composed instead of the raw exception.